**How to prepare a contract with /signature-request**

These instructions cover the preparation stages of the /signature-request skill in Anthropic's Legal Productivity Plugin. The skill says of itself that it assists with legal workflows and does not give legal advice, and it asks that you confirm a document is in final form before it is sent for signature.

**Start the command.** The form is `/signature-request $ARGUMENTS`, where the argument is hinted as `<document or contract to send>`.

**Supply the document.** You can upload a PDF or DOCX file. You can give a URL to a document in cloud storage or a CLM (contract lifecycle management system), which the skill writes as the placeholders `~~cloud storage` and `~~CLM`. You can also refer to it in plain language, as in the skill's own example, "The Acme Corp MSA we finalized yesterday".

**Work through the checklist.** Seven items are verified before routing:

```markdown
## Pre-Signature Checklist

- [ ] Document is in final, agreed form (no open redlines)
- [ ] All exhibits and schedules are attached
- [ ] Correct legal entity names on signature blocks
- [ ] Dates are correct or left blank for execution date
- [ ] Signature blocks match the authorized signers
- [ ] Any required internal approvals have been obtained
- [ ] Document has been reviewed by appropriate counsel
```

**Have the signing details ready.** The skill directs Claude to gather four things: the names, emails and titles of the signers; whether the signing order is sequential or parallel; whether anyone needs to approve internally before the counterparty signs; and which CC recipients should get a copy of the executed document.